**`Sandboxing needs WSL2` (Claude Code)**

`Sandboxing needs WSL2` is an error from the `/sandbox` command in Claude Code, and the fix is to move your Linux distribution from WSL1 to WSL2. First, open PowerShell and find the distribution's name:

```powershell
wsl -l -v
```

Next, set that distribution to version 2, replacing `<distribution>` with the name you found:

```powershell
wsl --set-version <distribution> 2
```

The error concerns Bash sandboxing, which limits where Claude's shell commands can write and which hosts they can reach.